**Switching Claude Code from pay-as-you-go to a Max subscription**

*Been running Claude Code on Claude Console pay-as-you-go. Just bought Max. How do I move it over?*

Open Claude Code and run this command inside it:

```
/login
```

That lets you switch from your Claude Console pay-as-you-go (PAYG) login to your subscription plan, and it works for individual Pro, Max, and Ultra plans alike.

On a fresh setup the path has three steps. Make sure your Pro, Max, or Ultra subscription is active, install Claude Code, and, when the prompt appears during setup or first use, sign in with the same credentials you use for Claude. Signing in that way is what connects the subscription to Claude Code.